Nikolai runs infrastructure for a freight company that uses Claude Platform on AWS. He has to blank out a faulty routing note in an agent's memory history, but the command a colleague shared expects an Anthropic API key, and he works with AWS credentials.

On Claude Platform on AWS, the beta Redact a Memory Version call goes to a regional host, is signed with AWS SigV4, and names the workspace in a header:

```bash
curl https://aws-external-anthropic.$AWS_REGION.api.aws/v1/memory_stores/$MEMORY_STORE_ID/memory_versions/$MEMORY_VERSION_ID/redact \
    -X POST \
    -H 'anthropic-version: 2026-10-21' \
    -H 'anthropic-beta: agent-memory-2026-07-22' \
    --aws-sigv4 "aws:amz:$AWS_REGION:aws-external-anthropic" \
    --user "$AWS_ACCESS_KEY_ID:$AWS_SECRET_ACCESS_KEY" \
    -H "x-amz-security-token: $AWS_SESSION_TOKEN" \
    -H "anthropic-workspace-id: $ANTHROPIC_AWS_WORKSPACE_ID"
```

The region appears twice, in the host and in the signing string. `MEMORY_STORE_ID` is the `memstore_...` ID of the memory store, and `MEMORY_VERSION_ID` is the `memver_...` ID of the history entry to redact. Nikolai's session token goes in `x-amz-security-token`.